**Can I use the off switch for dynamic workflows as an emergency stop on self-hosted Claude Managed Agents? And where does it go?**

It isn't an emergency stop. The switch goes in the settings file, not in `.env`, and takes effect when you apply the change:

```yaml
workflows:
  enabled: false
```

This turns dynamic workflows (beta) off, but workflow runs that are already open keep going until they finish or you end each one. To halt them, list them with the server's `sched` command and `runs`, then use `end-run <session-id> <run-id>` or `end-run <session-id> --all`. Also note that sessions can't be started with an agent that still has workflows while the feature is off.